**Q: I thought Claude Code summarizes any conversation left idle, yet mine never are. What has to be true for it to happen?**

Idle compaction is on by default only when every one of these conditions holds:

- **Session:** an interactive terminal session, the VS Code extension's chat panel, or the desktop app's Code tab running on your machine or over SSH.
- **Auto-compaction:** `autoCompactEnabled` is on. In the VS Code chat panel and the desktop app, `precomputeCompactionEnabled` also isn't `false`.
- **Prompt cache:** the conversation uses the one-hour prompt cache TTL (time to live).
- **Size:** the context has reached the token threshold, 200,000 by default and adjustable.
- **Idle time:** about an hour has gone by since the last request, with your computer awake until then.

If any one fails, the conversation isn't compacted while idle.